**Skillfully's roadmap for Claude**

Skillfully's roadmap, as set out in Anthropic's case study of the recruiting company, included two planned directions. One was expanding Claude's role in giving job seekers personalized feedback and coaching, helping candidates understand their strengths and potential growth areas. The other was powering new automations that help employers deliver a brand-positive candidate experience at a global scale. These were plans at the time of the case study, not features it described as delivered.